For an internal IT helpdesk bot, Dmitri wrote his own loop in Go: send a message, see whether Claude asked for a tool, run it, send the result back, repeat. He also marks caching points by hand in each request. Both pieces of code break whenever a teammate edits them.

Version 1.26.0 of the Anthropic Go SDK (anthropic-sdk-go), released on 2026-02-19, addressed both chores. It added `BetaToolRunner`, a client helper for automatic tool use loops, which takes the place of a hand-written loop like his. The same release added top-level cache control, also called automatic caching, where cache control is set at the top level of the request.

Dmitri's project is pinned at 1.25.0, one minor version short. Upgrading to 1.26.0 or later makes `BetaToolRunner` and top-level cache control available together.